`span.outcome_evaluation_start` and `span.outcome_evaluation_end` are among the Claude Managed Agents stream event types listed for Amazon Bedrock (beta). The first marks the beginning of an evaluation cycle. Between them, `BetaManagedAgentsSpanOutcomeEvaluationOngoingEvent` is a periodic heartbeat that distinguishes a running evaluation from a stuck one. The end event carries the verdict and aggregate token usage: `needs_revision` means another cycle follows, while `satisfied`, `max_iterations_reached`, `failed` and `interrupted` are terminal. Amazon Bedrock does not support outcomes, however, so sending `user.define_outcome` there fails with a 400 error.